`platform_cost_report_viewed` is the Claude Compliance API activity that records that the cost report was viewed. It is one of the types returned by `GET /v1/compliance/activities`. The activity defines no fields specific to the report: apart from `type`, it holds only the common fields `actor`, `id`, `created_at`, `organization_id` and `organization_uuid`. Of these, `id` and `created_at` are optional strings, and the two organization fields are optional and may be null.